**Q: My chat UI shows the little notes Claude writes between tool calls. What should I change so it works on Claude Sonnet 5.6?**

Set the thinking display. That step applies to any app that shows thinking text or the text between tool calls, so your UI qualifies. Your Messages API response code also has to handle thinking blocks, because thinking is always on with Claude Sonnet 5.6.

One more step is conditional. Show progress and avoid timeouts if any of these describe your app:

* It streams thinking summaries.
* It uses LiteLLM.
* It has a client that waits for text.

These steps are on the migration checklist for all seven starting models.